**Can someone paste a working curl for one day of artifact activity? Do I have to send the version header?**

This calls the Claude API's beta Get Artifact Activity endpoint for September 1, 2026:

```bash
curl -G https://api.anthropic.com/v1/organizations/analytics/artifacts \
    -H 'anthropic-version: 2026-10-21' \
    -H "Authorization: Bearer $ANTHROPIC_API_KEY" \
    -d 'date=2026-09-01'
```

The `anthropic-version` header is optional on this endpoint, so the request can go without it; the command above includes it with the value `2026-10-21`. The `-G` flag makes curl send `date` as a query parameter on a GET request. Replace `2026-09-01` with the UTC day you want, in YYYY-MM-DD format and no earlier than 2026-01-01. The key in `$ANTHROPIC_API_KEY` needs the `read:analytics` scope.